`versions.list` and `archive`, both under `client.beta.agents` in the Ruby SDK's beta namespace, each return a timestamp about a Claude Managed Agents agent. Chaining `auto_paging_each` onto `versions.list(agent.id)` walks through every version, and each item exposes `version` and `updated_at`. Calling `archive(agent.id)` archives the agent and returns an object with `archived_at`. The two time values both respond to `.iso8601`.

```ruby
client.beta.agents.versions.list(agent.id).auto_paging_each do |version|
  puts "Version #{version.version}: #{version.updated_at.iso8601}"
end

archived = client.beta.agents.archive(agent.id)
puts "Archived at: #{archived.archived_at.iso8601}"
```